Why would a `for await` loop over Claude's beta tool runner throw in the middle of a tool call? One reason is tool-input JSON that the TypeScript SDK cannot parse at all, which rejects the iteration and calls for a surrounding `try`/`catch`. A milder case is parseable input with missing or mistyped fields: the Zod schema of a `betaZodTool` catches it, and `run()` is not called. Both outcomes are decided when the tool's content block closes, which is when the SDK parses input for a tool using eager input streaming, enabled by `eager_input_streaming: true`.